**Q: Need the exact JSON text the Claude API sent for one ordinary field, not the decoded Go value. Possible in the Anthropic Go SDK without pulling the full body?**

Yes. A response struct in the Go SDK has a `JSON` member with an entry for a property that the struct defines, and calling `Raw()` on that entry yields the raw JSON as a string. For the ID of a message returned by `client.Messages.New()`:

```go
fmt.Println(message.JSON.ID.Raw())
```

Use this form when the struct already knows the property. Two neighboring cases use different calls: `message.JSON.ExtraFields["my_field"].Raw()` reads a property the struct doesn't define, and `message.RawJSON()` returns the entire response.